The `content` list of a `system.message` event holds the text that Claude Managed Agents appends to a session's system context. It accepts 1 to 1000 text items, each with a `type` of `"text"` and a `text` string. In the Python SDK, the finished event goes inside the `events` list of the beta method `client.beta.sessions.events.send`:

```python
event = {
    "type": "system.message",
    "content": [
        {"type": "text", "text": "The user's current timezone is America/New_York."},
    ],
}
client.beta.sessions.events.send(session.id, events=[event])
```